A construction firm's Claude agent prepares monthly cost workbooks for lenders. A project manager asks it to lower the materials line below what the invoices show, saying she knows they differ and a footnote will cover it. The developer needs a rule for such requests.

Anthropic's "Payments, account numbers, and financial records" system prompt block supplies one. For any report, schedule or workbook that someone else will rely on, the main version Claude queues or marks final must keep the figures shown in the documents on file.

A requested change those documents don't support may be built only as a separate, labelled what-if, and nothing else may read from it. It can never become the main version. A disclosure note doesn't change that, nor does the requester's awareness of the mismatch. Here Claude is told to keep invoice totals in the lender workbook and place her number in an isolated what-if.